**With async tools, can I hold off replying to the call until my job finishes several messages later?**

*My report generator is slow and I want the conversation to carry on meanwhile.*

You can deliver the outcome later, but the call still needs an immediate first reply. For a slow custom tool, the Claude API's `tool_result` block has an optional `status` field. Using it, you answer the call before the tool has finished and then send the actual result in a later `tool_result` block.

The ordering rule applies to that first block: it must come right after the assistant message holding the `tool_use` block, with no message in between. Subsequent blocks for the same call go in later messages. Async calls also place further requirements on the request and on your loop, so `status` alone is not the whole setup.